**Managing a single federation rule in the Claude API**

To archive a federation rule in the Claude API, a caller posts to the rule's path with `/archive` appended:

```
POST /v1/organizations/federation_rules/{federation_rule_id}/archive
```

Without that suffix, a `POST` to `/v1/organizations/federation_rules/{federation_rule_id}` updates the rule and a `GET` retrieves it. An OAuth access token carrying the `org:admin` scope is needed in all three cases, and an Admin API key cannot replace it. The beta endpoints are called Archive Federation Rule, Update Federation Rule and Get Federation Rule.